**Q: The Claude Tag console won't accept `https://gateway.example.com:8443/claude/` as our gateway. What format does it want?**

A gateway address for federated agent access is an HTTPS host name only, with no path, port, query, or trailing slash. Yours has a port, a path, and a trailing slash. The host name needs a domain, like `gateway.example.com`, uses only letters, numbers, hyphens, and dots, and has at most 253 characters (current behavior, may change).

The console also rejects these and names the reason:

- an IP address
- a private-network name
- an Anthropic-owned host
- a host that cloud providers use for token exchange

Separately, the connection check refuses a host name that resolves to a private address.